# Change request: prepare two AKS node pools for `gateway` egress

**System:** self-hosted Claude Managed Agents on Azure Kubernetes Service (AKS).

**Reason.** LocalDNS is a DNS proxy on each node, and AKS might enable it automatically. In the `closed` and `gateway` egress modes, a sandbox that can reach LocalDNS refuses to start. It has to be off in every pool able to run sandboxes or the egress gateway.

**Preparation.** Save Microsoft's LocalDNS configuration template as `localdns.json` and change its top-level `mode` to `Disabled`.

**New pool.** Add `--localdns-config ./localdns.json` to the `az aks nodepool add` command. The pool uses Pod Sandboxing, and its nodes get the label `cma.anthropic.com/sandbox-node=true` and the taint `cma.anthropic.com/sandbox-node=true:NoSchedule`, the same pair that Amazon EKS sandbox nodes use. Test the chart on this cluster before agents do real work on it.

**Existing pool.** Run the LocalDNS test from the documentation in the release archive. If it shows LocalDNS on, update the pool:

```bash
az aks nodepool update --resource-group my-group --cluster-name my-cluster --name mypool \
  --localdns-config ./localdns.json
```

**Impact.** The nodes are reimaged. Commands running in sandboxes stop, and `/workspace` files are kept.

**Verification.** Before upgrading in `gateway` mode, test each address and port that the mode's startup check covers, from a running sandbox pod where no session has run a command. LocalDNS on AKS uses `169.254.10.10` and `169.254.10.11` on port 53:

```bash
kubectl -n cma exec <pod-name> -c worker -- nc -z -w 3 169.254.10.10 53 && echo reachable
```

The passing result is an exit code from `kubectl` and nothing else. The word `reachable` means that the startup check would fail. An error naming the pod or `nc` means that no test took place.